**`AgentDefinition` (Claude Agent SDK for Python)**

`AgentDefinition`, imported from `claude_agent_sdk`, defines a sub-agent, which is a worker that the main agent delegates to. Its `description` says when the orchestrator should delegate to this agent, and `prompt` holds the agent's instructions. The `tools` list is this agent's own allowlist. The `model` field is an optional override, such as `"haiku"`.

```python
from claude_agent_sdk import AgentDefinition

researcher = AgentDefinition(
    description="When the orchestrator should delegate to me",
    prompt="You are a research analyst. Given a question, ...",
    tools=["mcp__myserver__tool_name"],  # this agent's allowlist
    model="haiku",                       # optional override
)
```